Owen built an internal code-review tool on top of Claude Code's SDK. Colleagues complain that it gives no sign of how close they are to their usage ceiling or when the ceiling lifts. He has been counting requests himself and guessing.

The SDK gained types for this in Claude Code 2.1.45 (February 17, 2026). That release added `SDKRateLimitInfo` and `SDKRateLimitEvent`, which enabled SDK consumers, meaning programs like Owen's, to receive rate limit status updates. The updates include utilization, reset times and overage information. Owen can replace his home-made counter by handling these status updates in his tool. Utilization can drive a usage indicator, the reset time answers the question of when colleagues can continue, and the overage information can be shown alongside them.